A service failure, a contract negotiation or a customer complaint carries high stakes, emotional sensitivity or a need for complex judgment. A small business reviewing its work for AI automation should leave tasks with those traits to people. The Claude Academy course AI Fluency for Small Businesses gives them their own group in its "Mapping automation opportunities" exercise, and names that group "Human should handle".